**`agent`, `environment_id` and `vault_ids` in a deployment**

The fields `agent`, `environment_id` and `vault_ids` show what a Claude Managed Agents deployment (beta) points to in the example response of the Claude API's Get Deployment endpoint. `agent` is an object with an `id` starting `agent_`, `"type": "agent"` and a `version` number. `environment_id` holds an ID starting `env_`, and `vault_ids` is an array of IDs starting `vlt_`.

```json
{
  "agent": {
    "id": "agent_011CZkYpogX7uDKUyvBTophP",
    "type": "agent",
    "version": 1
  },
  "environment_id": "env_011CZkZ9X2dpNyB7HsEFoRfW",
  "vault_ids": [
    "vlt_011CZkZDLs7fYzm1hXNPeRjv"
  ]
}
```